**`RejectedExecutionException` and the timing of client closure**

`RejectedExecutionException` is the failure an async call in the Anthropic Java SDK can end with when its client was closed before the call finished. An async request to the Claude API returns a `CompletableFuture` and may still be in progress after the code that started it has moved on. If this exception shows up around shutdown, check whether the client is closed while such futures are pending, and wait for them to finish before closing.